The very first record in a translation agency's tool is flagged as "not in the log," although it clearly carries a position number. The culprit is a truthiness check that treats 0 as missing. In Access Transparency, an `anthropic_access` event from the Compliance API Activity Feed gives its place in the organization's transparency log (beta), an append-only signed record, as the integer `transparency_log_leaf_index`. The count is zero-based, so 0 is a valid position, and a value of 41 means the forty-second leaf. Events that have no leaf omit the field altogether. In Python, the check should test for presence:

```python
if "transparency_log_leaf_index" in event:
    leaf_index = event["transparency_log_leaf_index"]
```

With that change, the first leaf is recognized, and only events lacking the field are treated as having no leaf.